**Two-step recovery from a scope-change 5xx (Linked billing on Claude Platform, beta)**

The recovery procedure for a scope change whose code exchange failed with a 5xx response has two steps, and the second is conditional:

1. Send the customer to approve again, requesting the new scopes.
2. If the exchange from that approval returns `invalid_grant`, unlink the customer and have them link again.

It matters because Linked billing, the beta feature for billing Claude API requests to a customer's Claude organization, refuses customer-billed requests until a new exchange succeeds.